**Python SDK 1.2.0 and the matching releases for the Files API**

Python SDK 1.2.0 is the first Anthropic Python release whose beta Files namespace, `client.beta.files`, stops sending the `files-api-2025-04-14` header. From that release on, the namespace returns the same shapes as the stable `client.files`, with type names that begin with `Beta`. The same change starts in these releases of the other SDKs:

- TypeScript 0.122.0
- C# 12.44.0
- Go 1.68.0
- Java 2.59.0
- PHP 0.45.0
- Ruby 1.67.0
- Rust 0.1.0, which is Rust's first release